# Worked example: one grant cycle with the Claude for Nonprofits plugin

Anthropic released the Claude for Nonprofits plugin on October 26, 2026 as a set of skills and connectors built with about 30 nonprofits. Besides responsible setup and operational work, it supports fundraising from research through reporting. This example follows a hypothetical fundraiser using the "Fund your mission" skills as Anthropic describes them.

**Before the cycle.** She runs the organization-mapping skill. Claude asks where each kind of record is kept, including grant files, donor data, finances, and policies, and offers to connect tools it can't yet reach. Because memory is on, the map is saved for her. Each later skill reads it first, so she doesn't repeat where things live.

**Finding prospects.** She requests research on donors, foundations, companies, and open grants, which comes back with sources cited.

**Choosing.** A foundation's RFP (request for proposals) arrives. She forwards it and gets a breakdown of eligibility, requirements, and what it would take to compete. Deciding whether to pursue it remains her work.

**Writing.** The RFP becomes a requirements list and a first draft built from her organization's own material.

**Talking to the funder.** She receives a brief before the call, then a write-up and thank-you note afterward.

**Reporting and stewardship.** Her grant report includes sources for its figures. Donor updates are drafted in the organization's voice, and when she asks how to re-engage donors she receives a stewardship plan.